**From refusal to retry: how a refused Claude API request proceeds**

When Claude refuses a request sent through the Claude API, the application receives a refusal response. That response has a defined set of fields, and Claude Platform also specifies when the refusal arrives. Both details shape the code that detects a refusal: the fields determine what the code reads, and the timing determines where in the flow the check belongs.

A refusal also has a classification, called the refusal category, which takes one of several values. Three things are defined for every value: what it covers, which models return it, and how to handle it. A handler that has read the category can therefore look up guidance for that particular value instead of applying a single rule to all refusals.

The refusal need not end the request. A fallback model is a model that takes over a request that was refused. The fallback models reference on Claude Platform answers two questions here, namely which models are able to take over and what to change in the request when they do. Picking an eligible model is one job, and adjusting the request for the handover is another.

The last topic is fallback credit. It depends on a credit token, and only in certain cases does a refusal have one. Possessing the token is not the whole requirement, because a retry that redeems the credit must match certain conditions. Code that retries after a refusal should first establish whether a token is present and then confirm that the retry satisfies the matching conditions.